**How do I authenticate this call on Google Cloud?**

*First time using Claude through Google Cloud (Anthropic managed). I want to retrieve a Managed Agents session resource from the terminal. What do I put in the Authorization header?*

Use an access token from gcloud as the bearer token. The documented curl request for the beta Get Session Resource endpoint generates it inline:

```bash
curl https://claude.googleapis.com/v1/projects/$ANTHROPIC_GOOGLE_CLOUD_PROJECT/locations/global/workspaces/$ANTHROPIC_GOOGLE_CLOUD_WORKSPACE_ID/invoke/v1/sessions/$SESSION_ID/resources/$RESOURCE_ID \
    -H 'anthropic-version: 2026-10-21' \
    -H 'anthropic-beta: managed-agents-2026-04-01' \
    -H "Authorization: Bearer $(gcloud auth application-default print-access-token)"
```

The shell runs `gcloud auth application-default print-access-token` and places its output after `Bearer`. No Anthropic API key appears in this request. Alongside the token, it sends `anthropic-version: 2026-10-21` and the beta header `anthropic-beta: managed-agents-2026-04-01`.